**`pause_turn` with the advisor tool**

`stop_reason: "pause_turn"` is how a Claude Messages API response ends when a call to the beta advisor tool (`advisor_20260301`) is left dangling, meaning the executor model has asked its stronger advisor model for guidance and no answer has come yet. The response then holds a `server_tool_use` block with no result. This stop reason applies only when no client `tool_use` block in the same turn is awaiting your result. The advisor runs once the turn is resumed.